`GET /v1/organizations/rbac_roles/{rbac_role_id}/permissions`, the Admin API endpoint that lists what a Claude Enterprise custom role grants, leaves out rows for features that are not enabled for the organization. As a result, a page of results might hold fewer rows than the requested `limit` even though `has_more` is `true`. The row count on a page therefore does not show whether the list has ended; the `has_more` field does.